Suppose an application asks Claude a new question about the same document every three minutes through the Claude API. Each question reuses the saved preprocessing and restarts the expiry clock without any additional charge, so the saved work remains usable for the next question. A pause longer than 5 minutes would outlast it. Five minutes, refreshed free on each reuse, is the default cache duration of prompt caching.